**Q: Does Contract Reasoning keep its data outside my project folder? It seems to carry things over between projects.**

It does. The Contract Reasoning skill in Claude for Healthcare keeps its state, the database and the observations log of user feedback, at `~/.claude/data/healthcare/documents/`. That location is machine-global, so learned knowledge carries across projects, and it persists across plugin upgrades.

To store the state elsewhere, set `$CLAUDE_HEALTHCARE_DATA`. The variable overrides the parent directory, and the skill's local server appends `/documents` to it. The server creates and writes the location itself, so no sandbox allowlisting is needed.